Each month, a finance analyst at a design agency asks team leads to guess how heavily their people use Cowork, and the guesses never agree. He wants a usage trend per person.

The OpenTelemetry export in Cowork monitoring, available on Team and Enterprise plans, supplies the numbers. Cowork logs an `api_request` event for each API request to Claude, and its `cost_usd` attribute holds the estimated cost in USD. Tracking `cost_usd` over time shows usage trends across users and teams. Grouping by `user.account_uuid` or `organization.id` produces per-user or per-team breakdowns.

These cost values are approximations, so he should not treat them as the bill. Official billing data is in the billing dashboard. Events flow only after an admin configures the OTLP endpoint, and sessions on a user's computer require Claude desktop app version 1.1.4173 or later.